**Q: My Claude Code plugin is nearly at 1.0 but not finished. How do I mark a build as alpha or beta?**

Add a pre-release label to the `version` string in `plugin.json`, the plugin's manifest file. The manifest reference in Anthropic's plugin-dev plugin shows three forms, each with a hyphen, a label and a number after the MAJOR.MINOR.PATCH version:

- `"1.0.0-alpha.1"` marks an alpha release.
- `"1.0.0-beta.2"` marks a beta release.
- `"1.0.0-rc.1"` marks a release candidate.

A beta build would be declared like this:

```json
{
  "name": "code-review",
  "version": "1.0.0-beta.2"
}
```

The plain `"1.0.0"` is the reference's example for the first stable release.